**Q: I'd like to try the full end-to-end evaluation from the Claude Cookbook's RAG guide over lunch. Are we talking seconds, minutes or hours?**

Minutes, going by the recorded run. In the Retrieval Augmented Generation (RAG) guide (July 2, 2024), the 100-question end-to-end evaluation of the Level 2 summary indexing pipeline took about 8 minutes 37 seconds, or roughly 5 seconds per question. That timing came from Claude 3 Haiku generating the answers and Claude 3.5 Sonnet judging them, and it covers that one pipeline's end-to-end pass.

Running the evaluations in full may hit rate limits, depending on your usage tier. If you are trying to conserve tokens, consider skipping the full end-to-end evaluation.